An ID that starts with `srvtoolu_` in a Claude API response, such as `srvtoolu_01A2B3C4D5E6F7G8H9`, marks a call to a tool that Anthropic executes. The prefix exists so that these calls can be told apart from client tool calls, the ones an application runs itself. Below, the prefixed ID belongs to a web search for a query:

```json
{"type": "server_tool_use", "id": "srvtoolu_01A2B3C4D5E6F7G8H9", "name": "web_search", "input": {"query": "latest quantum computing breakthroughs"}}
```

As its `type` field shows, the block holding such an ID is a `server_tool_use` block.